**Decision guide: is a process ready to be automated?**

Anthropic's Claude Code guide for startups (August 20, 2026) sets one condition in its third rule, "Trust, but verify," which it calls the necessary corollary to Rule 2, "Automate the tedium." The questions below apply that rule.

**Can the outcome be monitored and verified reliably?** If not, the process can't be automated, according to the guide. It stresses that no featured startup lets agents merge to main and hopes for the best, and that many operate in highly regulated industries requiring strong governance frameworks.

**Is there a golden set?** The guide uses this term for a group of verified question-answer pairs with which a team verifies an agent's accuracy. It recommends that every startup maintain multiple sets of evals for its key use cases and update them regularly, both to prevent drift and to evaluate future models.

**Can more than one answer be correct?** If so, exact comparison is a poor test. Cainex, which generates hospital billing codes from medical records, faces this case because a record can have several acceptable codings. Co-founder and CTO Uriah Israel said its back-test is therefore not a string match. It combines semantic matching against accepted sets, a judge that asks whether a difference is a real error or just another valid path, and further comparisons from Claude Code.

**Will regressions appear before release?** Cainex runs each candidate change across a golden set plus random samples and surfaces regressions before anything ships.

**What reaches the engineers?** At Cainex it is a short list of suggested edits, records that Claude Code couldn't resolve and questions it wants answered. Israel said engineers spend their time on "genuinely hard cases rather than the mechanical 80%."